A graduate student, Tomasz, has been checking a Claude Code data-cleaning job from his tablet in the library. He wonders whether he can shut down the lab workstation where he started it, since the conversation appears on the tablet anyway.

He should leave it on. He is using Claude Code Remote Control, which links claude.ai/code or the Claude mobile app to a session on his own machine. Claude keeps running locally the entire time, so code execution and filesystem access stay on the workstation. The web and mobile interfaces are only a window into that local session.

Two things must therefore hold while he works from the tablet: the workstation stays powered on, and the `claude` process on it keeps running. If he started with `claude remote-control`, that means leaving the process running in its terminal, where it waits for remote connections.